**Q: Can an MCP server ship reusable prompt templates? Which method fetches them?**

Yes, and the method is `prompts/get`. Prompts are one of the three core primitives that a Model Context Protocol (MCP) server can expose, alongside tools and resources. They are reusable templates that help structure interactions with language models, such as system prompts or few-shot examples.

Prompts are retrieved, which sets them apart from tools, the primitive that is executed with `tools/call`. Resources are also retrieved, but with a differently named method, `resources/read`. As an illustration, an MCP server that provides context about a database could include a prompt containing few-shot examples for interacting with its query tools.